**Video and audio on the Zoom Video SDK for Web `Stream`: a comparison**

In the Zoom Video SDK for Web, `client.getMediaStream()` returns the `Stream` object, which carries both video and audio functions. The table sets the two groups side by side as the navigation guide in the Zoom plugin for Claude lists them. A question mark marks an optional argument.

| Purpose | Video | Audio |
|---|---|---|
| Start and stop | `startVideo(options?)`, `stopVideo()` | `startAudio(options?)`, `stopAudio()` |
| Change device | `switchCamera(cameraId)` | `switchMicrophone(micId)`, `switchSpeaker(speakerId)` |
| List devices | `getCameraList()` | `getMicList()`, `getSpeakerList()` |
| Read the active device | `getActiveCamera()` | `getActiveMicrophone()`, `getActiveSpeaker()` |
| Adjust the media | `updateVirtualBackgroundImage(img)`, `mirrorVideo(enable)` | `enableBackgroundNoiseSuppression(enable)` |

Muting belongs to the audio group alone. `muteAudio(userId?)` and `unmuteAudio(userId?)` take an optional user ID, `muteAllAudio()` and `unmuteAllAudio()` take no argument, and `isAudioMuted(userId?)` returns a boolean.

Several functions exist only on the video side. These include `spotlightVideo(userId)` and `screenshotVideo(userId?)`, the latter returning `Promise<Blob>`. Capability checks are there too: `isSupportHDVideo()`, `isSupportMultipleVideos()` and `isSupportVirtualBackground()` return booleans, `getVideoMaxQuality()` returns a `VideoQuality`, and `getMaxRenderableVideos()` returns a number.

Rendering is also particular to video, and it comes in a current form and a deprecated one. The guide tags the canvas-based `renderVideo(canvas, userId, ...)` and `stopRenderVideo(canvas, userId)` as deprecated. The methods without that tag are `attachVideo(userId, quality)`, whose return value is a `VideoPlayer`, and `detachVideo(userId, element?)`, whose return type is `VideoPlayer | VideoPlayer[]`.